If Pixel and Events API figures for a TikTok Ads account disagree, or questions arise about deduplication, attribution, or conversion events sent from the browser and the server, the plugin TikTok Ads Optimizer - Automations.app has a skill aimed at diagnosing them. This Claude marketplace plugin lists that read-only skill as tiktok-ads-conversion-qa.